The support team at a logistics startup relies daily on a helper an engineer built for them, and the head of product asks whether customers should get it too. That path matches a pattern that "The Claude Code guide for startups" (August 20, 2026), drawn from interviews with more than a dozen companies, says it heard repeatedly. It has three steps. First, build an internal agent with Claude Code. Second, use it internally, a practice called dogfooding. Third, depending on the response, promote it to a customer-facing product. Promotion is conditional, so the internal reaction decides whether an agent moves on. The guide reports that the customer-facing version often uses the Claude API, SDK, or Claude Managed Agents. The pattern belongs to Rule 5, "Prototype, dogfood, productionize."